Plan on several minutes when scoring a full RAG (retrieval augmented generation) pipeline with the Claude Cookbook guide published July 2, 2024. There are 100 questions, and the recorded run spent about 5 to 6 seconds on each. Progress is visible during the wait because accuracy so far is printed periodically: the recorded run showed 0.6000 after 30 questions and then "Processed 40/100 questions. Current Accuracy: 0.6750". Depending on usage tier, rate limits can interfere, and anyone conserving tokens can consider skipping this step, which the guide calls the end-to-end evaluation.